# Reply to a colleague who wants to add Opus on Google Cloud

You asked whether our customers who use Claude Fable 5.1 with Enterprise Frontier Safeguards (EFS) can also get Claude Opus 5.5 under EFS. As a reminder, EFS is what lets our eligible customers use supported models while their safety data stays in a bucket that we or they hold.

On our current platform the answer is no. We serve these customers through Claude Models on Google Cloud (Google managed), and for EFS customer traffic it lists three models in total: Claude Fable 5.2, Claude Fable 5.1 and Claude Fable 5. It has no Opus entry at all.

We can stay on Google Cloud by using the other offering, Claude Models on Google Cloud (Anthropic managed). That is the one to choose for a supported Opus, Sonnet or Haiku model. Its Opus coverage matches the Claude API and has seven versions: Claude Opus 5.6, 5.5, 5, 4.8, 4.7, 4.6 and 4.5. Claude Opus 5.5 is among them, in beta on the Messages API.

You also floated Amazon Bedrock (bedrock-runtime). It would not help here, since it carries the same three-model Fable limit as the Google managed platform and lists no Opus model either. Those two platforms resemble each other in other ways too: each offers EFS for customer traffic in beta through the Messages API, and each starts with setup steps of its own.

The steps we followed for the Google managed platform were specific to it. The Anthropic managed offering has different setup instructions, so please put time for that work in the plan.